**Two commands to run after the tunnel chart rolls out**

The rollout has finished, and you want to know whether your Claude Enterprise MCP tunnel on Kubernetes has connected to Anthropic. Look at two things: the readiness of the gateway pods, and what the tunnel client has logged. For a stack in the `mcp-tunnel` namespace, these commands show both:

```bash
kubectl -n mcp-tunnel get pods -l app.kubernetes.io/component=gateway
kubectl -n mcp-tunnel logs -l app.kubernetes.io/component=gateway -c tunnel-client --prefix --tail=-1 |
  grep -E "relay authenticated|at capacity"
```

The log comes from the container named `tunnel-client`, and the `grep` narrows it to the two messages that the connection check depends on.